**Q: When lots of agents are fixing failing tests in a migration, does each one rebuild the binary to check its own patch? That's how I assumed Anthropic did it.**

No. In step 6 of Anthropic's code migration process with Claude Code, described in July 2026, only one process may rebuild the binary: a build daemon. The fixer agents, which work on failed tests, only write patches. The daemon collects those patches into a batch, rebuilds once, re-runs the affected tests and feeds the results back to the loop. Anthropic's reason is cost: this arrangement serializes the most expensive operation instead of letting multiple agents trigger it independently.